Nomvula edits webinars for an online fitness brand and asked her developer to save each session's video to disk automatically. The developer wants a pattern that picks out the video and knows when the save has finished.

The Zoom plugin's Recording & Transcription guide, part of the partner-built Claude plugin in Anthropic's knowledge-work-plugins repository, selects files whose `file_type` is `MP4` and passes each to this function:

```javascript
async function downloadRecording(file, meetingUuid) {
  // Download URL requires authentication
  const downloadUrl = file.download_url;
  
  const response = await axios({
    method: 'GET',
    url: downloadUrl,
    headers: {
      'Authorization': `Bearer ${accessToken}`
    },
    responseType: 'stream'
  });
  
  // Save to file
  const writer = fs.createWriteStream(`recordings/${meetingUuid}.mp4`);
  response.data.pipe(writer);
  
  return new Promise((resolve, reject) => {
    writer.on('finish', resolve);
    writer.on('error', reject);
  });
}
```

Axios requests `file.download_url` with `responseType: 'stream'`, and `response.data` is piped into `fs.createWriteStream`. The returned promise resolves on the writer's `finish` event and rejects on `error`, so calling code can await a completed file.